A hospital group's procurement analyst is weighing two options for an old scheduling application: move it unchanged to new servers, or retire it and buy a commercial package. A colleague suggested the code-modernization plugin for Claude Code, and she wonders which of its build commands fits.

None of them does. The plugin's README calls these options Rehost (move as is) and Replace (buy a product), and since neither changes any code, its build commands `uplift`, `transform` and `reimagine` do not apply. The README adds that the analysis is still useful for both. She can start with:

```
/code-modernization:modernize
```

and choose *Understand it first*. That produces the assessment, the map, the business rules and a plan, and rebuilds no code.